# Design note: where tool spans come from in Managed Agents self-hosted sandboxes

**Context.** With Claude Managed Agents, API tracing covers the session and the tools that the API runs. A self-hosted sandbox changes who executes the tools: your sandbox does. OpenTelemetry spans for those tools therefore originate in the Anthropic SDK, not in the API.

**Span structure.** In the Python, TypeScript, and Go SDKs, the environment worker (the component that runs the tools) records one span per tool that it runs and one per request that it sends. Each work item gets a single `anthropic.environment.work` span that groups them. When the worker submits a tool result, the API span of that request nests beneath the matching SDK span.

**Requirements.** Two things must be in place:

- SDK tracing is configured in the process that runs the worker: the SDK is installed, a tracer provider is registered, and an exporter points to your platform.
- The sandbox is allowed to reach your observability platform or OpenTelemetry Collector over the network.

**Reading the result.** A request's SDK span and API span share a name, so the request can look duplicated. The span kind or `service.name` distinguishes them. A different cause of duplicates is a second library that also traces the SDK, in which case one of the two should be turned off.

**Related: traces through MCP servers.** Whenever the SDK calls an MCP tool, its tool span is the current span. An MCP server can add spans under it if the client library puts trace context in `_meta` and the server reads it. Python's `mcp` package (from version 2.0) and C#'s `ModelContextProtocol` package send it. The MCP SDKs for TypeScript, Go, Java, Ruby, and PHP don't send it on their own.